Get Skill and Get Version are the single-item fetches of the Skills API on Claude Platform. Get Skill returns one skill, identified by `{id}`. Get Version returns one version of that skill, so its path extends the skill's path with `/versions/{version}`. Both use the `GET` method.

```
GET /v1/skills/{id}                       (Get Skill)
GET /v1/skills/{id}/versions/{version}    (Get Version)
```